**Why some columns are empty in Claude Code plugin analytics**

Five columns stay blank in Claude Code's plugin analytics rows: the runtime's version, the process's memory, the request's betas, the subscription tier and the calling agent. Only the engine knows these, and they are not on `$`, the interface plugins use. The rest matches the CLI's own rows and is collected once per session: event id, device and account ids, session id, model, client type, entrypoint, interactivity, the repository's remote hash, and an `env` block fed partly by `$.session.machine()` and `$.session.version()` that also covers terminal, shell, CI and version control. The built-in `telemetry` mod assembles these rows.